A backend developer maintains an internal ticketing system that AI agents will soon call. She asks a colleague how an agent can prove what it is when no person logs in and no shared key is handed out.

Workload Authorization Grant (WAG), an open standard built on OAuth, handles this with a short exchange:

1. The agent's platform, such as Claude Tag or Claude Managed Agents, gives the agent its own short-lived credential.
2. The agent presents that credential to the system's authorization server.
3. The authorization server checks that the credential came from a trusted platform.
4. The authorization server returns an access token.

Because the credential belongs to one agent, there are no shared keys, and access is scoped to that agent's permissions. Anthropic introduced support for WAG on December 8, 2026.